**DATE_TRUNC and date formatting in sql-queries**

`DATE_TRUNC` cuts a date down to a period such as a month, and the sql-queries skill of Anthropic's Data Analyst plugin (anthropics/knowledge-work-plugins) records two ways of calling it. PostgreSQL, Snowflake and Redshift put a quoted unit first. BigQuery puts the column first and leaves the unit unquoted. Formatting splits too: PostgreSQL and Snowflake use `TO_CHAR`, while BigQuery uses `FORMAT_DATE` or `FORMAT_TIMESTAMP`.

```sql
-- PostgreSQL, Snowflake, Redshift
DATE_TRUNC('month', created_at)
-- BigQuery
DATE_TRUNC(created_at, MONTH)
TIMESTAMP_TRUNC(created_at, HOUR)

-- PostgreSQL, Snowflake
TO_CHAR(created_at, 'YYYY-MM-DD')
-- BigQuery
FORMAT_DATE('%Y-%m-%d', date_column)
```